An on-call engineer has a Claude agent that hunts for the cause of failed payments by reading log files one at a time. Claude reads a log, decides whether it explains the failures, and moves on. The engineer notices that requests keep swelling with text from logs that Claude has already ruled out.

Each new request resends the full text of every log that Claude has already read. By the 20th log, a request carries 19 logs that Claude no longer needs.

Context editing, which is in beta, is the feature for long tasks full of tool results that have served their purpose. Once a request passes a token count that the engineer chooses, or the default of 100,000, the API replaces the oldest tool results with placeholder text. Here those results are the old logs, and the most recent few stay as they are.